A piece of software you are setting up shows a field for a key and needs it filled in before it can send requests to Claude. What belongs in that field is a Developer API key, a secret you create that is sent with each request to the Claude API. Such a key may reach a single workspace or several workspaces. Don't use an Admin API key there, because that kind of key can't call Claude.